**One refusal parser for both the Messages API and Managed Agents?**

*We call both products, and I'd love a single function that spots classifier stops. Same event, same fields, I assume?*

The signal sits in a different place in each API, so you need two branches. Both concern streaming refusals, responses that a safety classifier halts mid-stream.

A Messages API stream ends with `stop_reason` `"refusal"`, and `stop_details` (`category` and `explanation`) comes on the `message_delta` event.

Managed Agents reports on the `session.status_idle` event instead. There, `"refusal"` in either `stop_reason.type` or `stop_details.type` marks the turn as refused. Check both, because a refused turn can show `"end_turn"` or a `null` `stop_details`. The Messages API behavior is Available; the Managed Agents one is in beta on the Claude API and Claude Platform on AWS.